**Did my older Claude API keys get an expiry date when key expiration launched?**

*I noticed an expiration choice while creating a key in the Claude Console, and now I'm worried about the keys we made before that.*

Existing keys were unaffected. The option arrived on July 8, 2026, and it applies when you create an API key or an Admin API key, on the Console's API keys and Admin keys pages. You choose a preset, a custom duration, or **Never**. Anthropic emails the key's creator before expiration for keys with a lifetime of at least 7 days, so don't count on that email for a shorter-lived key. To check your keys programmatically, call List API Keys in the Admin API, which reports each key's expiration in the `expires_at` field.